**I keep seeing `IChatClient` mentioned next to Claude and .NET. Is that an Anthropic type, and what does it buy me?**

`IChatClient` is not defined by Anthropic's package. It is an interface from the `Microsoft.Extensions.AI.Abstractions` library, and the Anthropic C# SDK supplies an implementation of it.

The benefit is interoperability. Both `AnthropicClient` and `Anthropic.Services.IBetaService` can be used with other libraries that integrate with those core abstractions. The MCP C# SDK, whose library is named `ModelContextProtocol`, is one case: its tools can be used directly with an `AnthropicClient` exposed through `IChatClient`.

Exposing the client that way starts with `AsIChatClient` and a model ID:

```csharp
using Anthropic;
using Microsoft.Extensions.AI;

AnthropicClient client = new();

IChatClient chatClient = client.AsIChatClient("claude-opus-5-6")
    .AsBuilder()
    .UseFunctionInvocation()
    .Build();
```